Is there a special parameter that tells Claude to write a summary asynchronously? No such format is needed. The parallelism is supplied by application code, for example a Python `ThreadPoolExecutor`, which starts an ordinary compaction request and lets the conversation move on. The request and the returned block match those of the regular compaction loop, and so do the procedures for resuming from a summary and for dealing with an error or an absent summary. Running the standard request this way is what Claude Platform calls background compaction, a beta feature.